**I assumed unlinking a customer removes their user profile. Why is it still in the Console, and what about the tokens I saved?**

Unlinking doesn't delete the profile. In Claude Platform OAuth Linked billing (beta), the user profile is the record you created in your organization for the customer, and the connection is what ties their Claude organization to it. An unlink ends the connection only. The profile stays, and its status changes to **Unlinked**.

The OAuth tokens issued for that connection are a different matter: they stop working once the customer is unlinked. You can go ahead and remove them from your secret store.